Suppose `ant organization:users list`, which lists a Claude organization's members, starts returning 401 in your admin shell. The admin token in that shell's environment is short-lived and is never renewed there. Rerun the `export` line below first, since it fetches a new token when the old one has expired. If that doesn't clear the 401, repeat the `ant auth login` command you signed in with, such as `ant auth login --profile admin --admin`, and export once more into `ANTHROPIC_AUTH_TOKEN`.

```bash
export ANTHROPIC_AUTH_TOKEN=$(ant auth print-credentials \
  --profile admin --access-token)
```